**What files should I gather before a vendor review in Claude Cowork, and where does the finished memo end up?**

Collect the vendor's SOC 2 report, their security questionnaire responses, the data processing agreement (DPA) and master services agreement (MSA), and your company's risk framework. Drag them all into one folder on your computer, then give Claude access to that folder in the Claude desktop app. A typical layout looks like this:

```
Vendors / Northwind / risk-review
  northwind-soc2-type2.pdf
  security-questionnaire.xlsx
  northwind-dpa-and-msa.docx
  vendor-risk-framework.pdf
```

The same folder serves as input and output. Claude reads the documents from it and writes the scored memo and the mitigation list back into it.